The `answer` in a session's deployment log decides two of the Keycloak realm tests for workload authorization grants from a self-hosted Claude Managed Agents deployment. Each test expects its own value after the test agent calls a tool:

| Temporary change | Required `answer` |
| --- | --- |
| A different **Custom audience mapping** value | `invalid_grant` |
| A `jwt-claim-enforcer` claim name that grants lack, such as `platform_test` | `invalid_request` |